A developer sizing long prompts for a Claude model reached through a Google Cloud project, in the offering that Anthropic runs, has no separate set of size limits to learn. Whatever limit a given model has on the Claude API carries over unchanged. Context window sizes are identical between the Claude API and Claude Models on Google Cloud (Anthropic managed), model for model.